**Outdated repository names in a Claude Tag Bundle list**

A configuration file can still hold a name that a repository has since given up. If a request adds that former name to a Bundle through the beta Claude Tag API, available only to Claude Enterprise organizations, it fails with `400` and this message:

```text
an entry is a repository's former name; `details.current_names` gives the entry to send
```

Look up the right entry in `error.details.current_names`, put it where the old name was, and resend the list. The failure is identified as `repository_renamed`.